**There's a spreadsheet export on my laptop that I want a Claude agent to analyze. Do I paste its contents into a message, or can the Anthropic Java SDK send the file itself?**

The SDK can send the file itself. For Managed Agents, which live under the beta client in Java, upload it with `client.beta().files().upload(...)`. The call takes a `FileUploadParams` from `com.anthropic.models.beta.files`, and its `.file(...)` builder method accepts a `java.nio.file.Path`:

```java
import com.anthropic.models.beta.files.FileUploadParams;
import java.nio.file.Path;

var file = client.beta().files().upload(FileUploadParams.builder()
    .file(Path.of("data.csv"))
    .build());
System.out.println("File ID: " + file.id());
```

Keep the value of `file.id()`. That file ID is how you refer to the upload afterwards, when you mount it into a Managed Agents session as a file resource.